**`cannot_sign_out_primary_owner` and `cannot_sign_out_self`**

These two error codes, both with HTTP status `400`, come from the Claude API's Sign Out User endpoint (`POST /v1/organizations/users/{user_id}/sign_out`, in beta for Claude Enterprise organizations). `cannot_sign_out_primary_owner` means the target is the organization's primary owner, whom no API key or token can sign out. `cannot_sign_out_self` means the target is the user that the calling API key or token belongs to.